**Pitfall: deeply nested references**

Deeply nested references are links in an Agent Skill that pass through one referenced file to reach another, instead of starting at the main `SKILL.md` file. They are a pitfall because Claude might read such a file only in part. On meeting a nested reference, Claude might preview the content with a command like this one rather than reading the entire file:

```bash
head -100
```

The outcome is incomplete information, since whatever the preview did not show goes unread.